**Q: Claude wrote "Here is a JSON dictionary…" above my data and `json.loads` choked. Do I have to redo the request?**

No, plain string parsing can recover the JSON from the reply you already have. The Claude Cookbook recipe "Prompting Claude for JSON mode" (March 3, 2024) got that kind of preamble from `claude-haiku-4-5` and handled it in Python:

```python
import json

def extract_json(response):
    json_start = response.index("{")
    json_end = response.rfind("}")
    return json.loads(response[json_start : json_end + 1])
```

The slice runs from the first `{` through the last `}`, which drops any text before and after the object. This search stops being adequate when a long, complicated prompt produces several JSON outputs in one reply. For that case, have Claude put each JSON item in XML tags and extract them by tag.